**How an open Claude Desktop on 3P app picks up an administrator's change**

When an administrator updates the managed configuration or the bootstrap server's response while Claude Desktop on third-party (3P) is running, the app spots the difference at its next periodic check. For most settings it then asks the user to restart, and once 24 hours have passed by default it requires the restart. That deadline comes from `relaunchEnforcementHours`. The check runs every 10 minutes unless `configRecheckIntervalMinutes` specifies otherwise. Only version 1.46388.1 and later re-check a managed configuration this way.